`agents/analyzer.md` belongs to the `agents/` directory of skill-creator, a skill in Anthropic's claude-plugins-official GitHub repository for creating, improving and measuring skills. The skill's SKILL.md gives the file's subject as "How to analyze why one version beat another". Like `agents/grader.md` and `agents/comparator.md`, it contains instructions for a specialized subagent and is meant to be read when Claude needs to spawn that subagent.